**Q: I rotated the key I use to prove domain ownership to the MCP Registry. I added the new TXT record beside the old one to be safe, and now verification fails. Why?**

The old record is the cause. With DNS authentication for the official MCP Registry (currently in preview), a stale TXT record left on the domain apex is tried first, and it makes verification fail even though the new record is there. Keeping both is therefore not a safe fallback.

Remove the previous `v=MCPv1` record from the apex, meaning the bare domain such as `example.com`, and leave the one that holds your new public key. Keep that record on the apex too, because the registry does not see records under a selector like `_mcp-auth.example.com`.